**Q: Finance reports make my eyes glaze over. Is the monthly write-up from month-end-prep going to read like something a CFO wrote?**

It is meant not to. Step 7 of the month-end-prep skill, in Anthropic's Small Business plugin, asks Claude for a plain-English profit and loss (P&L) narrative, aiming for 150–250 words. The skill describes it as the kind an owner would share with a spouse or accountant, "not a CFO memo."

Claude is told to avoid jargon and to define anything that isn't plain English, such as "MoM" for month over month. The headline uses a currency code and never a bare symbol, as in the skill's example: "March came in at AUD 12,400 net, up 6% from February."